Sadia Ochieng, a cloud engineer, is writing the policy for an AWS KMS key that will encrypt one Claude Platform Workspace's stored data, and she wants the key limited to that Workspace. The value she needs is `compartment_id`, a string in the `BetaWorkspace` object that the Claude API's beta Create Workspace endpoint (`POST /v1/organizations/workspaces`) returns. It identifies the Workspace's encryption compartment. When an AWS KMS key is configured as a customer-managed encryption key (CMEK) and is not bound to a user profile, the KMS key-policy condition should reference this value, which scopes the key to that compartment. Sadia creates the Workspace, copies `compartment_id` from the response, and places it in the condition of her key policy. Anthropic's CMEK integration guide gives the full required key configuration.